The web fetch tool is a Claude API tool that Anthropic launched in beta on September 10, 2025. It allows Claude to retrieve the full content of webpages and PDF documents that have been specified. Both kinds of target are covered by the same tool, so it applies whether the material Claude needs is published as a webpage or as a PDF file.